Claude Sonnet 4.5 produced reference designs that Diode Computers' electrical engineers preferred 8 out of 10 times, Anthropic reported on December 12, 2025. The result came from a blind head-to-head evaluation on a test set of generated circuit board reference designs. The evaluation used three models: Claude Opus 4.1, Claude Sonnet 4 and Claude Sonnet 4.5.